**Q: I'm an architect trying to picture the flow. How do the model, the agent and the data connect at Block?**

Bradley Axen, Block's Principal Data and Machine Learning Engineer, called it "a complete workflow loop" in Anthropic's case study on Block. The LLM runs through a Databricks endpoint. That model is connected to goose, Block's open source agent system, also known as codename goose. Goose can then call back to Databricks to reach Block's databases and datasets. Databricks therefore appears at both ends of the loop: it serves the model, with Claude as the default, and it is the route goose takes to the data.